**Q: Since the Claude API already ignores cleared reminders, filtering them out of `messages` should be harmless on Claude Fable 5.1, right?**

It isn't harmless. Those reminders are turn-scoped system messages (`role: "system"` with `clear_at: "next_user_message"`, beta header `mid-conversation-system-clear-at-2026-08-21`), and clearing only hides them from the model. They remain part of the conversation history. Deleting one, or changing its text, counts as an edit to earlier turns, and on Claude Fable 5.1 that invalidates the thinking blocks that came after it. A filter also gains you nothing, because cleared copies cost no input tokens. The safe pattern has two parts: leave every earlier copy exactly where it is, unchanged, and append a fresh copy each turn after the user message that holds the tool results.